**Claude Tag and the incident audit trail**

Claude Tag makes Claude a member of workplace chat channels under its own identity, and it was available in Slack when Louis Claxton's "The AI-native SDLC playbook" appeared on August 21, 2026. According to that playbook, an incident handled in a channel with Claude Tag gets its audit trail from the channel itself. The request, the diagnosis, the human authorization and the fix all stay in the place where the incident was handled. Anyone in the channel can guide and action the response.